**We've connected a few MCP servers already, and I had the impression that Flourish only lets Claude look up a user by email and has nothing for invitations. Is that so?**

No on both counts. The Flourish MCP Server, listed as Flourish Financial in the Claude marketplace, has three user-search tools: flourish_search_users_by_email, flourish_search_users_by_id and flourish_search_users_by_name. Email is therefore one of three search routes, alongside ID and name.

Invitations have two tools of their own, flourish_invite_user and flourish_get_pending_invitations. Managing invitations is also one of the activities that the listing says financial advisors can carry out from Claude. Together these five account for more than half of the server's nine tools.